**Chats were kept, but tasks still expired**

Nikhil, a platform engineer, wrote a special rule so that the documentation writers' idle sessions would be kept. Their chats survived, while their tasks kept disappearing on the company's short schedule.

On a Claude apps gateway, a policy that leaves out one of the Claude Desktop retention keys lets its users get a shorter period for it from a policy listed later, such as the catch-all policy. Nikhil needs all three keys at `3650` in the policy's `desktop` block: `chatSessionRetentionDays`, `coworkSessionRetentionDays`, and `codeSessionRetentionDays`. The middle one is the earlier name of `taskSessionRetentionDays`, and it is the name to use on the gateway.

The policy should match only the writers and come before every other policy that matches them. Any other settings the writers need must be copied into it.